**Practicing agent composition and prompt engineering**

Someone who wants practice deciding which tools and sub-agents an agent should have, and how to prompt it, does not need to build those components first. In the workshop for the Claude Agent SDK (Python), the tool and sub-agent libraries come already written, and the attendee's job is to combine them into an agent suited to a chosen use case. That session is called the breakouts, and its materials sit in the `02-breakouts/` folder of the `anthropics/agent-sdk-workshop` repository.